**Q: I call `aquery` once on LlamaIndex's SubQuestionQueryEngine, so that's one request to Claude, right?**

No, it makes several. `SubQuestionQueryEngine` is the LlamaIndex Python engine that breaks a multi-document query into sub-questions, and every sub-question's answer gets its own call to the Claude Messages API. The Claude Cookbook notebook "SubQuestionQueryEngine" (March 1, 2024), configured with `Anthropic(model="claude-opus-5-5")`, shows this with logging set to INFO. For a query comparing Uber's and Lyft's investments, the engine generated four sub-questions, and each of the four sub-answers was preceded by its own line:

```
HTTP Request: POST https://api.anthropic.com/v1/messages "HTTP/1.1 200 OK"
```

When you estimate request volume for this engine, count at least one Messages API request per sub-question instead of one per `aquery` call.